"We need small discussion groups in our online book club meetings," a community manager tells the consultant who maintains her site's embedded Zoom meetings. The request could mean a person clicking controls during the call or software arranging everything, and the consultant has to find out which.

The partner-built Zoom plugin in Anthropic's knowledge-work-plugins repository recommends an answer pattern in its Component View breakout rooms reference:

1. If the user is on Component View (the Meeting SDK web view that uses `ZoomMtgEmbedded`), confirm whether they are trying to automate breakout rooms or just use the built-in UI.
2. If they need automation, identify the exact SDK version and view, then confirm whether the needed API exists for that view, without assuming parity between views.

The site runs Component View, so the consultant asks the first question. The version and API checks follow if she wants automation.